Text deltas and input JSON deltas are the two types of content block delta in a streaming response from Anthropic's Messages API, as recorded in the Claude Cookbook guide "Retrieval augmented generation" (published July 2, 2024, and built on the Claude documentation of that time). A content block delta is a partial, incremental update to one block of content in the response. A text delta carries a `text` field, which holds the next piece of text content. An input JSON delta carries a `partial_json` field, which holds the next piece of JSON input.